Marcus, a consultant on Claude's Max plan, uses a work account and reschedules a dozen client meetings a week through Claude. Every change stops for his confirmation, and he wonders whether something is misconfigured.

This is the default for Claude's Microsoft 365 connector with a work or school account. Outside "Automatically approve" mode, in chat and Cowork, Claude asks for confirmation each time it:

- sends or forwards an email
- sends a Teams message
- creates, changes, deletes or responds to a calendar event
- sets an automatic reply

On Free, Pro, Max and Ultra plans, a user can choose Always allow for any of these tools, and Claude then uses that tool without asking each time. Marcus could choose Always allow for the calendar tools and keep confirmations for email. Team and Enterprise plans follow stricter rules, where choosing Always allow depends on admin settings.